**Which proposed administrators did an organization approve?**

The proposed administrators in a parent organization's Centralized Management setup can change, so an approval, a withdrawal or an inclusion refers to one particular version of them. The Claude Compliance API identifies that version with a date-time value. Look for it in `set_changed_at` on the `parent_organization_centralized_management_organization_updated` activity from `GET /v1/compliance/activities`. The field is optional, and it is absent when the activity only records that administrators were reminded to approve.